Breaking Minecraft diamond ore with a stone_pickaxe or a weaker tool yields no drop at all, so the agent needs an iron_pickaxe in hand first; there is no need to go as far as a diamond_pickaxe. That rule is stated in the `mining` skill of Agent Battle, Anthropic's Claude Managed Agents workshop demo in the anthropics/cwc-workshops repository, where agents compete to mine the most diamonds.